Task 4 of the initiating-coverage equity research skill, found in `anthropics/financial-services`, has a formatting checklist for the charts it generates. It calls for consistent styling across all charts, figure numbers that run in sequence, clear titles and captions, and a source citation on every chart. The task's success criteria add a further condition: the charts must be accurate and auditable back to their underlying data in the financial model or the valuation.